# Monitoring plan: watching EFS approvals with the Python SDK

An operations team at a platform offering Enterprise Frontier Safeguards (EFS) wants a dashboard of customers whose user profiles were marked as eligible. The Claude Console can't be the data source: it labels a marked profile **Pending** or **Rejected**, and displays nothing once Anthropic approves. The approval has to be read from `programs.efs` on `GET /v1/user_profiles/{id}`.

```python
import anthropic

client = anthropic.Anthropic()

def efs_state(profile_id):
    profile = client.user_profiles.retrieve(profile_id)
    efs = profile.programs.efs
    return "no status" if efs is None else efs.status
```

| Observation | Meaning | Dashboard action |
| --- | --- | --- |
| `pending` | Undecided | Hold the customer's requests back from the workspace with EFS on, then check later |
| `pending` that persists | Needs troubleshooting | Alert; the fix concerns a mark under the zero data retention (ZDR) terms |
| `active` | Approved | Release only when the `storage` and `human_review_exemption` features are `active` |
| A feature stays `inactive` | Needs troubleshooting | Alert; apply the fix for an inactive feature |
| `rejected` | Declined or withdrawn | Don't schedule another mark, because it changes nothing |
| `"no status"` | `programs.efs` is `null` | Alert; apply the fix for a customer with no status |

The hold on `pending` matters because Anthropic can refuse an unapproved customer's requests in a workspace with EFS on. The function above returns only the status, so the feature check is a separate step. A port to another SDK must adjust the empty test: `None` in Rust, `nil` in Ruby and `Optional.empty()` in Java. C# and Go read `Programs.Efs.Status`.